**The loop behind standard tool use**

In the Claude API, standard tool use proceeds one step at a time. Claude issues a call, the tool's result is placed in Claude's context, Claude reasons over that result, and only then does the next call go out. Each pass through this loop is a round trip. A task built from many dependent calls pays for every trip, so both latency and token use grow as the chain lengthens. Most of the intermediate data that lands in the context along the way is never needed again.